The team behind a restaurant booking tool runs an MCP server, a server that receives tool calls from Claude, to look up free tables. Their firewall rejects unknown callers, so the table lookups never reach the server. They want to know which source addresses to let in.

Anthropic sends requests to your systems, such as tool calls to an MCP server, from fixed outbound IP addresses. The IPv4 ranges are:

```text
160.79.104.0/21
153.61.208.0/20
```

"Outbound" describes the direction as Anthropic sees it. For the restaurant team's network, these requests are incoming traffic, so the two ranges belong in the rules that govern connections arriving at the booking server. These ranges serve a different purpose from Anthropic's inbound addresses, which a network connects to when it calls the Claude API.